While debugging a permissions problem, a developer is about to dig a saved token out of storage and decode it by hand to see its scopes and expiry.

`mcpdo`, the experimental MCP Inspector connection client, summarizes a stored access token without ever printing the token:

```bash
mcpdo auth/show my-server
```

The argument can be a URL or a name. If the token is a JWT, the output lists its decoded claims: issuer, audience, subject, client, scopes, and the issued-at and expiry times relative to now. The signature is not verified, so the summary does not prove that the token is authentic. If the token is opaque, he instead sees the `scope` and `expires_in` values from the token response.